**Q: What wording gets Anthropic's earnings-preview skill to kick in?**

The earnings-preview skill, part of the earnings-reviewer plugin in the `anthropics/financial-services` GitHub repository, lists its trigger phrases in the `description` field at the top of its `SKILL.md` file:

```
Triggers on "earnings preview", "what to watch for [company] earnings", "pre-earnings", "earnings setup", or "preview Q[X] for [company]".
```

The bracketed parts are placeholders: `[company]` stands for the company's name and `[X]` for the quarter number. The same description says when the skill is meant to be used, which is before a company reports quarterly earnings, to prepare positioning notes, set up bull/bear scenarios and identify what will move the stock.